`https://platform.claude.com/cookbook/cost-optimization-cost-optimization` is the address of Anthropic's cookbook "Cost optimization on the Claude API". The cookbook works through the cost-optimization workflow from end to end in runnable form. One caution applies: its client-side prune recipe does not account for preserved thinking, and Anthropic's Preserved thinking page governs which edits to conversation history are valid.